**Cheat sheet, please: what is the method called in each Claude SDK for answering tool calls myself from the tool runner loop?**

That move is a take-over: you send the assistant message and the `tool_result` blocks instead of the runner (beta). Names and effects differ:

| SDK | Method | Stops the tool function? |
|---|---|---|
| TypeScript | `runner.pushMessages` | Only with a `tool_result` for every call |
| PHP | `$runner->pushMessages` | Only with a `tool_result` for every call |
| Java | `runner.setNextParams` | Yes |
| Ruby | `runner.feed_messages` | Yes, but `max_iterations` skips those turns |
| Python | `runner.append_messages` | No |
| C# | `runner.PushMessages` | No |

Go is absent because it has no take-over. Its `AppendMessages` looks similar but does not take over, so gate in the tool's handler there.